Six months after a colleague left, Renée inherits a property listing tool whose prompt to Claude is one unbroken wall of text. House details, tone rules and sample listings run into each other. When an output looks wrong she cannot tell which passage caused it, and she hesitates to edit anything.

Restructuring the prompt with XML tags helps her as well as Claude, because tagged prompts are more maintainable and easier to debug. An XML tag is a named marker that opens and closes around a section, and she can choose names that describe the content:

```
<property_details>
...
</property_details>

<tone_rules>
...
</tone_rules>

<sample_listings>
...
</sample_listings>
```

When the tone needs changing, Renée knows which block to edit. When a listing comes out wrong, she can check the prompt one labeled section at a time.